Using a beta feature of the Claude API over raw HTTP means sending that feature's ID in a header, and the required header is `anthropic-beta`. Suppose a developer wants Claude Opus 4.8 to take over when safety classifiers decline a request to Claude Fable 5.2. This beta behavior, called refusal fallbacks, takes the `fallbacks` parameter in the body and a beta ID such as `server-side-fallback-2026-07-01` in the header:

```bash
curl https://api.anthropic.com/v1/messages \
  -H "anthropic-beta: server-side-fallback-2026-07-01" \
  -H "Content-Type: application/json" \
  -H "x-api-key: $ANTHROPIC_API_KEY" \
  -H "anthropic-version: 2026-10-21" \
  -d '{"model":"claude-fable-5-2","max_tokens":16000,"fallbacks":[{"model":"claude-opus-4-8"}],"messages":[{"role":"user","content":"Hello"}]}'
```